Diego, a business development lead, keeps his own homemade record of contacts. Colleagues keep messaging him to ask what he has on someone, and he would like them to look it up themselves.

Jackie Vullinghs, Partner at the venture capital firm Airtree, described a setup for this in an interview with Anthropic. She built a personal CRM with Claude Code, which some Airtree staff had used through the terminal. She then connected that CRM to Claude Cowork through a custom MCP, the link that lets Cowork reach her homemade system. Cowork has an accessible interface that Airtree rolled out across the fund. Because the CRM is connected to Cowork, others on the Airtree team can query it. Vullinghs cited the project when explaining that Cowork's value grows with the number of systems connected to it.